**Why are Stable MCP extension changes pinned to core protocol revisions?**

Implementers need predictable moments when behavior may change, and the earlier rules supplied none. SEP-2133 let maintainers change an official Model Context Protocol (MCP) extension whenever they chose, and it required a new identifier for every breaking change.

SEP-3392 (created 2026-09-25) used a change point that the protocol already had. Every MCP request declares a protocol revision, and SEP-2663 already defines extension behavior per protocol revision. A Stable extension therefore changes only when a new core protocol revision is released. This rule covers the Stable stage; Experimental and Beta extensions can still make breaking changes with Extension Maintainer approval only.